Deep into a long session building game levels with Claude Code, an indie developer notices that a file edit was skipped in auto mode. The message returned to Claude says:

```text
<tool> was not reviewed and did not run: the conversation is too long for auto mode's classifier. Claude Code will try to compact the conversation before the next request; if this action is still needed after that, issue it again and it will be reviewed normally.
```

The classifier is the model that checks actions for auto mode. His conversation had grown too long for it to check this action, so the action never ran.

Claude Code attempts to compact, or shorten, the conversation before the next request. Claude can then issue the action again for a normal review. When that compaction succeeds, the developer doesn't have to do anything.